**Haiku for generating evaluation test cases**

Haiku is the Claude model that the Claude Academy course "Claude with Amazon Bedrock" suggests for automatically generating test cases, the example inputs that make up a prompt evaluation dataset. The course presents it as an example of a faster model, without naming a specific Haiku version. The reasoning is that automatic generation produces multiple test cases, so a faster model makes sense for that job.